**`message_delta` on cut messages**

`message_delta` is a raw Claude API stream event that the Claude Agent SDK passes along near the end of a message, just ahead of `message_stop`, when partial messages are enabled. On a cut-off stream its arrival depends on the cause. It arrives when you interrupt the turn. After a dropped connection or a fallback to a non-streaming request, it can be missing. For that reason, code shouldn't wait for a `message_delta` on a message whose stream was cut.